Pass/fail scoring may be worth replacing when an eval cannot see the gain expected from a new Claude API prompt. The two cheaper remedies should be considered first, namely repeating each case more times (reps) and then enlarging the case set. Next in the cost order is changing how outputs are scored, so that the eval no longer relies on a binary result. The options for that lever are a pairwise metric or a continuous metric.